A paralegal supports attorneys who keep their work divided into separate matters. After a copy review, he needs to find the output, and he wants to know whether notes from other matters could have shaped it. The marketing-claims-review skill, in the `product-legal` plugin of Anthropic's claude-for-legal repository, defines both points for setups where matter workspaces are enabled in the practice-level CLAUDE.md.

Claude is told to load the active matter's `matter.md` file for matter-specific context and overrides, and to write outputs to that matter's folder:

```
~/.claude/plugins/config/claude-for-legal/product-legal/matters/<matter-slug>/
```

The skill also instructs Claude never to read another matter's files unless the `Cross-matter context` setting is `on`. None of this applies when matter workspaces are disabled, which is the default for in-house users; practice-level context is used then.